**Worked example: matching requests about a new analysis to IDMP Plugin skills**

Suppose an engineer has added the TDengine IDMP Plugin to Claude and wants a new analysis in IDMP. The plugin packages its abilities as skills, and three of them bear on this job. The order below is one illustration, and each match follows the skill's description in the Claude plugin marketplace.

*Request 1: "Is AI available here, and is there data it can use?"* This falls to `idmp-ai`, which confirms AI availability and usable data. The same skill can generate recommended questions or panels and inspect chat sessions.

*Request 2: "What does this attribute look like?"* The `idmp-attribute` skill fits, because it reads attribute definitions and values and checks history. If the engineer has an expression in mind, this skill evaluates it.

*Request 3: "Do we already have an analysis like this?"* Here `idmp-analysis` applies. It lists, searches and reads analyses, and it can resume one.

*Request 4: "Get ready to create the new one."* Preparing a create flow also belongs to `idmp-analysis`, which brings four checks: path, trigger type, sub-template and output attributes. Should a name need reserving or test data need writing, `idmp-attribute` covers reserving names and safely writing test data.

Analysis creation appears in two skill descriptions, in different terms. The `idmp-ai` skill creates analyses or panels from prompts, whereas `idmp-analysis` prepares create flows with its four checks.